Seven platforms carry the feature at stable status. Microsoft Foundry is one, and the Claude API itself is another. Google Cloud accounts for two, the Google managed and the Anthropic managed versions of Claude Models on Google Cloud. The remaining three are Claude Platform on AWS, Amazon Bedrock and Amazon Bedrock (bedrock-runtime). On data handling, it qualifies for zero data retention (ZDR), subject to restrictions on Covered Models. The feature is adaptive thinking, Claude's way of deciding per request whether to think and for how long.